A work tool that won't connect, a setup that was left partway through, and a further tool to add are three situations covered by a single command in the Unpaid Intern plugin. According to the plugin's Claude marketplace listing, the command that fixes the first, resumes the second and connects the third is `/connect`.